A university research lab's dashboard shows 40 channels one week and 43 the next, although the developer's code created none and manual setup is locked. She suspects a bug in her listing logic.

The count is likely right. Claude Tag read-only mode refuses setting a channel up in claude.ai's administrative settings, but some actions it allows set up a channel as a side effect, and the channel then appears in the Claude Tag API's list of channels. There are three such actions:

1. Someone uses Claude in the channel for the first time.
2. Someone saves an allowed setting on the channel.
3. Someone adds Claude to the channel in Slack, unless Claude is off there.

Her dashboard should treat the list as one that can grow without an API call. The Claude Tag API is in beta and is limited to Claude Enterprise organizations.